**`skill_name_taken`**

`skill_name_taken` is the `error_code` that Create Plugin Version (`POST /v1/organizations/plugins/{plugin_id}/versions`) returns with HTTP status 409. It applies when the Plugin is in the organization's library marketplace and the uploaded version adds a skill whose name matches an organization skill that the Plugins API does not list. The version is refused, and `details.skill_name` holds the conflicting name. The Plugins API is for Claude Enterprise organizations only, not for Claude Platform (Claude Console) organizations or organizations with HIPAA readiness enabled.